**Exit conditions of `run_loop`**

`run_loop`, the Python function that drives Claude async tools over the Messages API in Anthropic's tutorial (with `model="claude-opus-5-6"`), ends normally in three situations:

1. `stop_reason` is neither `tool_use` nor `end_turn`, for example `max_tokens`. That response is kept out of `messages`.
2. Claude ends its turn and no call is running.
3. Claude ends its turn while a call is running, and no running call finishes within 30 minutes.

The first exit looks like this:

```python
if response.stop_reason not in ("tool_use", "end_turn"):
    print(f"Claude stopped early: {response.stop_reason}")
    return
```